**Q: I mostly care about sending money and collecting payments through links. Which tools in the Airwallex connector for Claude deal with those?**

Five of the tools in the Airwallex Developer MCP server, the Model Context Protocol server listed in the Claude marketplace, cover those two areas. For transfers there are three: `create_transfer`, `list_transfers` and `simulate_transfer_result`. Payment links have two: `create_payment_link` and `list_payment_links`. Both groups include a create tool and a list tool, but only the transfer group includes a simulation tool. The listing tells developers to get started with their Airwallex sandbox credentials.